The cookbook-audit skill in the anthropics/claude-cookbooks repository rules out two roles for Anthropic Cookbooks. They are not simple tips and tricks: they do not teach "hacks" that work only for the current model generation, and they do not over-promise and under-deliver. They are also not production-ready code. The skill says cookbooks showcase use cases and capabilities rather than production patterns, and that excessive error handling is not required.